A clinical data manager is helping to specify a new AI-supported system for regulated development work. Her team keeps saying the records must be trustworthy, and she wants a standard that says what that means.

Anthropic's Enterprise AI Transformation Guide for Life Sciences points to ALCOA+, a set of data integrity principles. For software under Good Practice (GxP) expectations, the guide says data integrity should meet ALCOA+ principles so that records stay attributable, legible, contemporaneous, original and accurate.

The guide lists this among the things to build for from the start, next to risk-appropriate validation and tamper-evident audit trails, because retrofitting compliance after deployment is costly and sometimes impossible without rebuilding. The data manager can write the five qualities into the specification as requirements for the system's records.